`Anthropic\Bedrock\MantleClient` is the Anthropic PHP SDK's client for the Messages-API endpoint of Amazon Bedrock. Its constructor takes the region through the named argument `awsRegion`. The client reads AWS credentials from the environment, and doing so needs the additional package `aws/aws-sdk-php`.

```bash
composer require aws/aws-sdk-php
```

```php
use Anthropic\Bedrock\MantleClient;

$client = new MantleClient(awsRegion: 'us-east-1');
```